Is the firm moving toward bigger transactions, or staying with the smallest ones? A reporter covering company sales at the smaller end of the market asked this while profiling an investment bank that runs its deal work through an AI agent.

The firm is OffDeal, which helps founder-led businesses sell their companies and uses Archie, an agent built on the Claude Agent SDK. Anthropic's OffDeal case study states that in 2026 OffDeal's average deal size climbed from $11M to over $20M. The reporter should attribute both figures to the case study, describe them as an average per deal, and keep the year 2026 attached. The higher figure is given as "over $20M", so it is a lower bound and not an exact amount.